LawVu's connection to Claude is not limited to reading data from the legal platform. Its Claude marketplace listing names write actions that a user can carry out from within Claude: creating new matters or intake requests, updating the status of a matter, and creating tasks. LawVu is a platform for in-house corporate legal teams that covers matter management and intake, among other functions.